**Q: I assumed I could bump effort up for a single hard turn in a conversation. I'm on Claude Sonnet 5.5 with up-front thinking disabled, and the API refuses. Am I doing it wrong?**

The request is hitting a limit of the thinking mode. With `thinking: {"type": "between_tools"}`, the setting that disables up-front thinking on Claude Sonnet 5.5, effort is fixed for the conversation. A per-message `output_config.effort` whose value differs from the level already in effect gets a 400 error from the Claude API.

Per-message effort, a beta feature for changing the level partway through a conversation, needs adaptive thinking. Move the conversation to adaptive thinking if you want different effort on different turns. A change then holds for later turns until another one replaces it.